# Worked example: sizing one host for two Claude Code runner containers

An operator of a Claude Code self-hosted environment (public beta on Team and Enterprise plans) plans two runners on one Docker host, each at `--capacity 4`, meaning up to four concurrent sessions. That capacity doesn't give the per-session container isolation recommended before connecting production systems, which calls for `--capacity 1`, but the method is the same at any capacity.

The calculation starts from the sessions and not from the runner process. Runners poll for work, prepare checkouts, run lifecycle hooks and supervise sessions, while the load comes from each session's Claude Code process and the builds, test suites, package installs and MCP servers it starts. The operator uses the suggested starting values for one session: 4 GiB of memory, a 2 CPU request and a 4 CPU limit.

**Session count.** Neither runner counts the other's sessions against its `--capacity`, so the host must hold 4 + 4 = 8 sessions.

**Memory.** 8 × 4 GiB = 32 GiB, plus whatever the host's own processes use.

**CPU.** 8 × 2 = 16 CPUs from the request. Letting all eight sessions burst at once uses the limit instead: 8 × 4 = 32 CPUs.

**Processes and threads.** Docker's `--pids-limit` applies to one container, so four sessions share each limit. Suppose the operator measures one session peaking at 300 processes and threads. Four need 1,200, and a limit of 2,400 leaves room for builds that need twice as much.

**Storage.** Each runner gets its own container. Both use the same `--base-dir` path, but on storage that the other container doesn't mount, which gives each runner its own working directory.